It is the 18th of the month, and the marketing lead at a language school sees that ad spend already looks high. She needs to know whether she will go over the monthly amount, and whether some money should shift from one channel to another before a spring promotion.

The PaidSync plugin, which connects Claude to a user's own ad accounts, includes a skill called `budget-pacing` for such questions. It is meant for use when someone asks if they will overspend the monthly budget, about pacing, where to add or move budget, which channel is worth it, or whether to scale. It also applies to a spend cap or alert and to a promo budget. If a budget move comes up, Claude is instructed to change the account only after she says yes.